Priya leads an engineering group of forty developers. Every Friday she posts a message asking people how much they used Claude Code that week, then types the guesses into a spreadsheet for her director. The numbers are vague and half the team never answers.

The Claude API has a beta endpoint that replaces the survey: Get Claude Code Usage Report. It retrieves usage metrics for an organization's Claude Code users, aggregated per day, and it exists so that organizations can analyze developer productivity and build custom dashboards. The call is:

```
GET /v1/organizations/usage_report/claude_code
```

Priya passes a UTC date in the required `starting_at` query parameter and receives that day's records in a `data` array. The records include sessions, commits, pull requests, lines of code, tokens and estimated cost, which she can load into a dashboard of her own design.